**Where a file from a connected app lands in Claude Code**

A file that Claude Code on your computer saves from a connected app is kept for 30 days by default and then deleted, so anything worth keeping should be copied elsewhere. Asking Claude to copy it into your project is also how you put it to use there. Plan mode saves no files at all. With file transfers with connectors, which is in beta, Claude Code displays the saved file's path, and that path leads to a `connector-downloads` folder under `~/.claude/projects`.